Second opinions mid-turn don't happen unless you opt in. If a Claude Managed Agents (beta) agent should keep doing its own work yet be able to ask another model how to plan, how to get unstuck, or whether the result is ready, give the session's primary thread a model to consult:

```json
"advisor": { "type": "enabled", "model": "claude-opus-5-6" }
```

That entry belongs in the agent's `multiagent` block and accepts nothing beyond `type` and `model`. It is the `advisor` setting, disabled by default and not supported on Amazon Bedrock.